**Q: If the new unified Claude experience is already running in an organization, does it get grandfathered in when CMEK is switched on afterward?**

No. If an Enterprise organization turns on customer-managed encryption keys (CMEK) after turning on the new unified Claude experience, the experience becomes unavailable. Enabling it first doesn't create an exception. The new unified Claude experience, listed in admin settings as Chat and Cowork unified, brings chat and Cowork together in one conversation, and it currently isn't available to organizations that use CMEK. Those organizations use chat and Cowork instead, and their admins can't turn on Chat and Cowork unified. CMEK support is planned for a later release.